Commit access to a repository amounts to influence over any Claude Managed Agents session that mounts it. A contributor, an external pull request once merged, or a compromised dependency can plant or alter skill files, and nothing reviews them before they load as the session starts. An agent holding `bash` or `web_fetch` has the means to act on that text. Two precautions follow: restrict mounts to trusted repositories, and when outsiders contribute, audit beforehand the directory where repository skills live, `.claude/skills/`.